**Core capabilities of Claude Cowork?**

The Claude Cowork product guide, which Anthropic published on June 5, 2026, counts four among them: local file access, subagents, long-running work and scheduled tasks. Anthropic introduces the four with the word "including," so they are examples of the core capabilities and not necessarily the full set. The guide covers them together with its explanation of what makes Claude Cowork, Anthropic's knowledge work agent, different from conversational AI tools. Local file access refers to the fact that Claude Cowork, running in the Claude desktop app, reads and writes local files.